The teacher plan document (`id: teacher_plan`) in Anthropic's `k12-lesson-differentiation` skill is built from a Markdown outline that fixes the content and order of its `sections`. For a social studies lesson, each `##` heading in the outline becomes one section, and the body under that heading becomes that section's blocks. Two outline headings are:

```markdown
## Learning Objective
## Differentiation Overview
```

The standard, misconceptions and exit ticket use `from_shared` blocks, and the bold fields use `labeled` blocks.